`Stopped watching Artifact: <name>` is the Claude Code message that a comment watch has ended on an artifact, a live page published from your session to claude.ai. When it's followed by `(idle)`, `(connection lost)`, or `(made room for a newer watch)`, ask Claude to republish the artifact, which restarts the watch. A watch that Claude Code started on its own can end after several hours without activity. Comment watching needs Claude Code v2.1.228 or later.